**Q: What kind of migration is the Claude Code Migration Kit actually for?**

Total ones. The Claude Code Migration Kit, published in the GitHub repository anthropics/code-migration-kit-with-claude-code, gives this test in its README: "Use this kit when the move is total — when every file must cross and the old language ends up deleted." Check your project against both parts. Every file has to end up in the new language, and none of the old language remains when you finish. A move that can proceed gradually falls outside that description. The README's example is JavaScript→TypeScript, where TypeScript is a superset, files can be converted one at a time with no parallel codebase, and the kit is mostly unnecessary.